# Practice problems: self-hosted Agent Proxy setup messages

Each problem shows a message from setting up the self-hosted Agent Proxy for Claude Code sessions.

**Problem 1.** The proxy reports `secret config: entry 2 of 3 (ids sorted)` at start. Its secrets file lists the ids `zeta`, `alpha`, and `mid`, in that order. Which entry is faulty?

*Answer.* Entries are counted in id order, which gives `alpha`, `mid`, `zeta`, so entry 2 is `mid`. Fix it and restart the proxy.

**Problem 2.** Requests are answered 503, and the log has `agent_proxy_hook_failed` lines with the `reason` field set to `timeout`. What failed?

*Answer.* The request hook, the `request` file in the proxy's hooks folder, failed. The field says how, and its other values are `start`, `exit`, `response`, `busy`, `body`, `body_timeout`, `files`, and `canceled`. Run the hook on a sample request.

**Problem 3.** Setup shows `omits CertSign`. Which files do you replace?

*Answer.* This is a certificate authority (CA) error, like `not a CA`, `lacks a subject key identifier`, `the CA's key must be RSA`, and `combined CA PEM`. Follow the steps for replacing the proxy's serving CA, and use only the two new `interception-ca` files.

**Problem 4.** You see `source IP is not in this environment's allowed_source_cidrs allowlist`, yet the proxy's address is already on the list. What else could be refused?

*Answer.* An orchestrator, or a runner that registers directly instead of through the proxy, can also be the refused machine. Its outbound address has to be added to the environment's address list, either by the organization admin who set the list or by your Anthropic account team.